Claude for Financial Services counts due diligence and research among its common use cases. In this use, it synthesizes data from multiple sources, which accelerates deal analysis from weeks to days. The product connects Claude directly to financial data providers, for which the organization needs valid licenses. It is intended for research and analysis and is not built for investment advice.